`top_p` could be combined with extended thinking in Claude's Messages API under a range that Anthropic announced on May 22, 2025. When extended thinking was enabled, a request could set this nucleus sampling parameter to values between 0.95 and 1. A setting of 0.97, for example, fell inside the permitted range.